**Restoring Claude Code access after a OneLogin mismatch**

A developer whose Claude Code CLI showed an email mismatch error during authentication needs to log in again after the admin has corrected the OneLogin mappings and completed the full sync. The goal is to see that the email used for login is the one on the seat that SCIM provisioned. In Enterprise plans and Console organizations using SCIM provisioning, where this problem arises, the verification step is to repeat this command and check the email:

```
claude auth login --enterprise
```